Halfway through a long contract-estimating run for a roofing firm, an admin tidied up and retired the agent's notes. The run kept going, but its attempts to save new findings were refused, and the admin asked how to undo the change.

There is no undo. The notes are a Claude Managed Agents memory store (public beta), small text documents that persist across sessions, and the admin used its `archive` operation, which has no unarchive counterpart.

The symptoms match what archiving does. Sessions that already had the store attached keep their attachment, while the store rejects new memory writes. No new session can attach it, its memories can't be created or updated, and the store itself can't be updated. The API can still read its memories, so the developer can create a fresh store with `client.beta.memory_stores.create(...)` in Python and write the needed content there.